**Key state or location, and missing permissions: two attach causes**

"Key state or location" and "missing permissions" are two causes of a failed customer-managed encryption key (CMEK) attach on Claude Platform on AWS. The first covers the key, which must be enabled, single-Region, and in the same AWS account and region as the workspace. The second covers you: the principal you're signed in as needs `kms:DescribeKey`, `kms:Encrypt`, and `kms:Decrypt` on the key.